**Q: My machine has no `python3`. My understanding is that the code-modernization plugin's `modernize-brief` command only treats its final report step as optional, so the run should still finish. Is that right?**

Yes, for that step. After writing the Modernization Brief, the phased plan that a steering committee approves, the command tells Claude to refresh the report by running this script:

```
python3 "${CLAUDE_PLUGIN_ROOT}/scripts/build_report.py" $system
```

Here `$system` is the system argument given to the command. The refresh is described as a convenience. If the script fails, or if `python3` is missing, Claude is told to say so in one line and carry on. It then goes on to present a summary of the brief for your approval.